**When do the actual documents get created in k12-lesson-plan-creation?**

At Step 5 (Output), which Anthropic's k12-lesson-plan-creation skill defines as happening in one turn. Its timing depends on the path the teacher took at the draft offer, the question asking whether to build the full packet or show a quick draft first. If the teacher chose the full packet, Step 5 runs immediately. If the teacher asked for the quick draft, Step 5 waits and then runs in the same turn that the teacher approves the draft and gives the go-ahead.